`thinking.block_binding`, a request setting, and `anthropic-beta`, the header that carries beta names, need no adjustment from an intermediary. A library, proxy or gateway that forwards Claude API requests for models with preserved thinking should pass both along as the caller sent them. The setting goes with the `thinking-binding-controls-2026-08-01` beta, and forwarding it after removing the beta header gets the request a 400 error.